`FileID` on `BetaManagedAgentsFileResourceParams` identifies which uploaded file a Claude Managed Agents (beta) session should have mounted. In the Anthropic C# SDK, the object goes in the `Resources` list of the request that creates the session, and the file must already have been uploaded through the Files API.

```csharp
var session = await client.Beta.Sessions.Create(new()
{
    Agent = agent.ID,
    EnvironmentID = environment.ID,
    Resources = [new BetaManagedAgentsFileResourceParams { FileID = meta.ID }],
});
```

`meta` here is the object describing the uploaded file.